**A database restore and the agent state it rewinds**

The database restore of a self-hosted Claude Managed Agents server returns it to the state captured in the backup. Every pause, forced stop, archive, and delete made since then is undone, so an agent paused afterwards is no longer paused. Keeping such a pause in force is an administrator's task: sandboxes must be kept from starting until those actions have been repeated. The work requires an administrator's credential and a terminal set up the same way as for pausing an agent.